**Giving a Claude managed agent an advisor model**

An agent that uses the `multiagent_20261001` multiagent type in Claude Managed Agents starts with no advisor. For the session's primary thread to consult a model partway through a turn, the beta Create Agent request (`POST /v1/agents` with `managed-agents-2026-04-01` in `anthropic-beta`) has to enable the feature and name the model, since enabling it without a `model` is incomplete. Sending `{"type": "disabled"}` states the default explicitly. The member that takes either object is `advisor`, and its enabled form looks like this:

```json
{"advisor": {"type": "enabled", "model": "<advisor-model-id>"}}
```